The `headers_wo` argument of the Anthropic Terraform provider's `anthropic_telemetry_destination` resource holds the request headers sent with each delivery, and it accepts at most 20 of them. A name is at most 128 characters, and two names can't differ only in case. A value is printable ASCII of at most 4,096 characters and can't begin or end with a space. Names and values together are at most 16,384 bytes.